scVI and scANVI differ in whether they need cell type labels, according to the scRNA-seq integration reference in the scvi-tools skill of Anthropic's bio-research plugin. scVI needs no labels, so it suits exploratory analysis and datasets where none are available. scANVI extends scVI with cell type labels for better biological preservation. It does require labels, but they can be partial: a dataset in which only some cells are labeled is acceptable.